An Enterprise account with MCP enabled is what a user needs before working with Ex Parte's patent-litigation research in Claude. Meeting that requirement does not lift the other limits: permissions on records still apply, and documents remain subject to availability. These conditions come from the Claude marketplace listing for the Ex Parte connector, which is offered to Ex Parte Enterprise users.